Before you let a colleague read Secrets in the namespace of a Claude Enterprise MCP tunnel, check which certificate option the install uses. In two of the three options, that permission exposes the key of the tunnel's certificate authority (CA). One is "Your own CA", where you supply the CA and its key. The other is "Setup token", where the setup component runs ahead of the rest of the install and stores a CA and a server certificate. The Kubernetes Secret that receives those two items is `mcp-tunnel`.